**Following one request through a server with single sign-on**

Priya has written an agent and now asks her company's self-hosted Claude Managed Agents server for her list of agents. The server trusts an OpenID Connect (OIDC) provider through this entry in its settings file:

```yaml
auth:
  issuers:
    - name: okta
      issuer_url: https://login.example.com/oauth2/default
      audiences: [api://cma-server]
      roles:
        - group: cma-admins
          role: admin
        - group: "eng-*"
          role: developer
```

Her client attaches the token as `Authorization: Bearer <token>`. The header works on every route that accepts the server API key, the server's shared key.

The token has to pass the server's checks. Had it failed one, Priya would have received a `401`, and an operator would find the reason in the log line containing `oidc token`.

Her role comes from the groups in the token. Priya belongs to `eng-search`, which matches `"eng-*"`, so she is a `developer`. If she were in `cma-admins` too, the higher role, `admin`, would win. A token whose groups match nothing in `roles` draws a `403`, logged as `token holds no role`.

The request leaves a log line with `auth=oidc`, the issuer name `okta`, and her subject after `sub=`. That issuer name is also stored as part of the creator of each resource, which is why `name` must not be edited after people have created resources.

The list that comes back holds only the agents that Priya created. A teammate's agent is absent, and asking for it by ID produces the answer that an unknown ID would. Agents made with the server API key before single sign-on was turned on are hidden from her in the same way. An `admin` would see all of them.